Hannah tests a web shop whose repository relies on `AGENTS.md`. She added an uncommitted file with reminders about her own staging setup, and from then on Claude Code stopped following the team's conventions on her machine, while her colleagues noticed nothing.

The file she added was `CLAUDE.local.md`. In Claude Code v2.1.277 and later, `AGENTS.md` is read by default only when the working directory and its parents contain no `CLAUDE.md`, `.claude/CLAUDE.md`, or `CLAUDE.local.md`. Her personal file counts in that check, so it stops Claude from reading `AGENTS.md` for her.

She doesn't have to give up her notes. In a terminal session she types `/config` to open the settings panel and sets **Project instructions** to `claude-md-and-agents-md`. From her next message, and in every new session, Claude reads her `CLAUDE.local.md` and the team's `AGENTS.md` together.